Runners paste race descriptions into a marathon calendar, and the site needs the city from each one as data it can store. The current code hunts through Claude's prose with a regular expression for something shaped like curly braces. The Claude API feature for getting a response that follows a JSON schema is structured outputs. The schema travels in `output_config.format` of the Messages API request, with `type` set to `json_schema` and the schema itself under `schema`:

```json
{
  "output_config": {
    "format": {
      "type": "json_schema",
      "schema": {
        "type": "object",
        "properties": { "city": { "type": "string" } },
        "required": ["city"],
        "additionalProperties": false
      }
    }
  }
}
```

This schema describes an object with one required string, `city`, and no other keys. When the response's `stop_reason` is `end_turn`, the calendar reads the JSON from the last `text` block. Under another stop reason, the JSON can be missing or incomplete.